To record a whole Zoom Video SDK session on Windows as one stream, an application handles the callback that carries every participant's audio mixed together. To work with one speaker at a time, it handles the callback that also identifies the user. Both belong to the `IZoomVideoSDKDelegate` interface: the first is `onMixedAudioRawDataReceived` and the second is `onOneWayAudioRawDataReceived`, which the Zoom plugin's Raw Audio Capture example says requires special setup.

```cpp
void onMixedAudioRawDataReceived(AudioRawData* data) override {
    // All participants mixed together
    // Best for recording entire session
}

void onOneWayAudioRawDataReceived(AudioRawData* data,
                                   IZoomVideoSDKUser* user) override {
    // Audio from specific user
    // Best for transcription per speaker
}
```